**Same repository, different upload on Mac and Windows**

Ines on macOS and Karl on native Windows both edit a tracked `.env` file, then run `claude --cloud` on a repository that Claude Code uploads as a bundle. Only Karl's session contains the edit.

On macOS, Linux, and WSL, the upload excludes uncommitted changes to some credential and key files, such as `.env`, `*.tfvars`, `id_rsa`, and `*.pem` files. It also excludes uncommitted changes to files that a git filter such as Git LFS manages. A `Left on this machine:` notice names the excluded files. The session starts with the committed version of each, or without the file if none is committed.

On native Windows, uncommitted changes to tracked files upload as they are, including credential and key files. To keep an edit out of the upload, Karl stashes that file before starting the cloud session.